**Q: I know the MCP spec well. My guess is that Anthropic's `build-mcp-server` skill still pulls in Claude-specific docs, since the spec alone wouldn't cover everything. Correct?**

Correct. The `build-mcp-server` skill in the mcp-server-dev plugin directs Claude to fetch this file before it answers questions or scaffolds a server:

```
https://claude.com/docs/llms-full.txt
```

That URL is the full export of the Claude connector docs. The skill's explanation is that the Model Context Protocol (MCP) spec is generic, while Claude has additional auth types, review criteria and limits. Loading the connector docs first is meant to make the guidance reflect Claude's actual constraints, which the spec by itself doesn't describe.